**Where the screening connector sits in the KYC Screener**

Read-only access to the screening connector is given to just one of the three tiers in the KYC Screener managed-agent template from Anthropic's `anthropics/financial-services` repository; the other two have no connectors. The tier that holds it is kept away from the untrusted onboarding documents and works with the `Read`, `Grep`, `Glob` and `Agent` tools. It is the `rules-engine` / Orchestrator tier.